`mcpdod.log` captures the stderr (standard error output) of `mcpdod`, the background daemon that holds connections open for the `mcpdo` command in MCP Inspector v2. The file lives in the daemon directory, `~/.mcp-inspector` unless `MCP_INSPECTOR_DAEMON_DIR` or `MCP_STORAGE_DIR` points elsewhere, and has mode `0600`. It is recreated each time the daemon starts, so it does not build up a history across daemon runs.